Anthropic's Messages API accepts four image types: `image/png`, `image/jpeg`, `image/webp` and `image/gif`. An MCP (Model Context Protocol) client that forwards a tool's image to Claude should check the MIME type against that set first. The client in the Python "Build an MCP client" tutorial, built on MCP Python SDK 2.4.0 or higher, emits the block below for a matching image and a placeholder text block for any other type:

```python
{"type": "image", "source": {"type": "base64", "media_type": block.mime_type, "data": block.data}}
```

The `block` being read here is an MCP `ImageContent`, imported from `mcp_types`.